**`list_sessions()` (Claude Agent SDK, Python)**

`list_sessions()` returns everything needed to render a session sidebar, such as each session's ID, summary, custom title, tag, git branch and last-modified time. It scales because it reads file stats plus slices from the head and tail of each transcript, and does not parse whole transcripts. The function is part of `claude-agent-sdk` from v0.1.51.

```python
for s in list_sessions(directory=DEMO_DIR):
    print(s.session_id[:8], s.custom_title or s.summary, s.git_branch, s.tag)
```

`DEMO_DIR` is the project directory. For long histories, `limit` and `offset` page through the results.